Receiving security control attestation changes is not the same as storing all of them. Two gaps can affect a pipeline that ingests every activity from Claude Platform's Compliance API: a handler that fails to pass along a `type` or field value it has never seen, and a reader that only moves forward and so skips an activity that turned up late. These are the two things to verify for Security posture activities when an integration already consumes the unfiltered Activity Feed at `GET /v1/compliance/activities`.